Analyzing a document can be split into key-theme extraction, sentiment analysis, and factual verification, all run at the same time before the insights are brought together. Code review divides similarly, with separate agents looking at separate vulnerability categories, and so do automated evaluations, with a different set of quality metrics per agent. Anthropic's March 2026 article on agent workflow patterns cites these as good uses of the parallel workflow.